**Q: Skills and plugins in the Claude Agent SDK: one option or two?**

Two. The `skills` option controls which skills load into the session, and the `plugins` option controls which plugins load. Neither name changes between languages, so you write `skills` and `plugins` both in the TypeScript `Options` object and in the Python `ClaudeAgentOptions`. Each is optional, like every field of the options object.

For skills, the working directory also matters. Claude Code reads it to determine where session skills are discovered. You set it with the `cwd` option, and it defaults to your process's working directory, so check `cwd` as well as `skills` when you set up a session.